Reviewing a contract through Claude is the subject of five tools in an Australian search plugin. The tool named for creating a review is `contract_review__create-contract-review`. A review's status, result and report link are named in `contract_review__get-contract-review-status`, `contract_review__get-contract-review-result` and `contract_review__get-contract-review-report-link`, and a contract summary is named in `contract_review__get-contract-summary`. The five appear together in the Claude marketplace listing for the InfoTrack plugin.